Whether a math-proof siege run closes with a SHORT or a FULL proof tail depends on one question: does the claims ledger show the headline goal settled and certified by two separate verify queries? If it does, the ledger script answers with a line starting `CONCLUDE` and the tail is short. Other output, usually `REJECT: …`, selects the full tail. An `ERROR:` line decides nothing, since it means the command was malformed; the session fixes it, putting the run directory DIR first as an absolute path, and tries again. The choice and the printed line both go into state.md. The command that answers the question is:

```
SCRIPT gate DIR
```